Two CPUs and 2 GiB of memory are free on the Kubernetes cluster of a podcast-editing service. An engineer there counts two pods in the plan for linking claude.ai to an internal episode-catalog MCP server and assumes the space is exactly enough.

It falls one pod short. The tunnel stack for an MCP tunnel in Claude Enterprise runs two pods, and a rollout adds one more, so the cluster needs room for three. Each pod requests 1 CPU and 1 GiB of memory, which makes 3 CPUs and 3 GiB in all.

The engineer also needs these tools for the deployment:

* `kubectl`
* Helm 3.19 or later
* cosign 3 or later, which checks the release's signatures and provenance
* OpenSSL 3

She frees up capacity for the third pod and checks each tool's version before starting.